**I'm new to this. When the Claude marketplace lists a PayPal connector, how does it explain what PayPal actually is?**

The PayPal connector listing in the Claude marketplace gives a one-sentence description: PayPal is "a global online payments system that supports online money transfers and serves as an electronic alternative to traditional paper methods like checks and money orders." Put simply, the listing presents PayPal as a way of moving money over the internet worldwide, filling the role that a paper check or a money order would otherwise fill. The connector itself is the PayPal MCP server, which enables AI agents to interact with that payments platform.